`claude-haiku-4-5` is the alias of Claude Haiku 4.5, an Active model whose dated full ID is `claude-haiku-4-5-20251001`. Its context window holds 200K tokens and its max output is 64K tokens, and no current recommended Claude model has lower limits. The alias is the recommended identifier for Claude API requests. This raw HTTP call to the Models API returns the model's live `max_input_tokens` and `max_tokens`:

```bash
curl https://api.anthropic.com/v1/models/claude-haiku-4-5 \
  -H "x-api-key: $ANTHROPIC_API_KEY" \
  -H "anthropic-version: 2026-10-21"
```